On a building site, an electrician named Yusuf snaps a wiring label and sends the picture to his bot. He wants the fine print to arrive exactly as his camera captured it.

The Telegram plugin for Claude Code downloads inbound photos to `~/.claude/channels/telegram/inbox/`. It includes the local path in the `<channel>` notification that goes to the assistant, so the assistant can open the file with `Read`.

Telegram compresses photos, however, so a picture sent the ordinary way is not the original file. When Yusuf needs the original, he sends the image as a document instead: he long-presses it and chooses Send as File.